**Validating and managing external keys from Rust**

Validation of an external key is a `POST` to `/v1/organizations/external_keys/{external_key_id}/validate`, answered with `ExternalKeyValidateResponse`. Creating a key (`POST /v1/organizations/external_keys`), reading it with `GET`, or updating it (`POST /v1/organizations/external_keys/{external_key_id}`) returns `ExternalKey`. A listing is a `Page<ExternalKey>`, and a deletion returns `ExternalKeyDeleteResponse`. The Anthropic Rust SDK gathers all of this on `client.organization().external_keys()`.

```rust
client.organization().external_keys().validate(p).await // p: ExternalKeyValidateParams
client.organization().external_keys().create(p).await   // p: ExternalKeyCreateParams
client.organization().external_keys().retrieve(p).await // p: ExternalKeyRetrieveParams
client.organization().external_keys().update(p).await   // p: ExternalKeyUpdateParams
client.organization().external_keys().list(p).await     // p: ExternalKeyListParams
client.organization().external_keys().delete(p).await   // p: ExternalKeyDeleteParams
```